**Tab icon badges for Claude Code in VS Code**

Tab icon badges are colored markers on Claude Code's tabs in VS Code. They were added in Claude Code 2.0.73 on December 19, 2025, as a VS Code feature. Two colors were defined: a blue badge showed pending permissions, and an orange badge showed unread completions.